A systems administrator has been asked to write a short internal note on what an integration will add to Claude before colleagues begin using it. He wants the exact names of everything that it exposes, so that his note is an accurate inventory.

The integration is the Glean connector from the Claude marketplace, which brings enterprise context to Claude through Glean's Remote MCP server. It provides eight tools:

```
search
code_search
employee_search
chat
gmail_search
outlook_search
meeting_lookup
read_document
```

Five of the names contain "search": the plain `search`, plus `code_search`, `employee_search`, `gmail_search` and `outlook_search`. The other three are `chat`, `meeting_lookup` and `read_document`. Email has two separate tools, one for Gmail and one for Outlook. The administrator can copy the eight names into his note as written, in lowercase with underscores between words.